# Decision guide: which `anthropic_skill` attribute answers your question?

The Anthropic Terraform provider, a public beta, includes the `anthropic_skill` data source for reading a skill. This guide matches common questions to its attributes.

**You need to tell one skill from another.** Use `id`, a read-only String that is the skill's unique identifier. The optional `skill_id` argument is described the same way and is the one you supply as input. For both, the format and length of IDs may change over time, so logic that assumes a fixed pattern could break.

**You need a name to show a person.** Use `display_name`, a human-readable, single-line label of up to 255 characters. It is always set: if it was left out at creation, it comes from the `name` field of the SKILL.md frontmatter. It cannot stand in for `id`, because it is not unique.

**You need to know when the skill appeared or changed.** Read `created_at` for its creation time and `updated_at` for its most recent update. Both are read-only Strings in ISO 8601 timestamp form.

**You need to know where the Skill came from.** Look at `type`, a String nested inside the read-only `source` object:

- `"custom"` means that the platform user authored it, and it is private to that user's workspace.
- `"anthropic"` means that Anthropic published it, and it is shared and read-only.
- `"anthropic_example"` identifies an Anthropic-published sample Skill.
- `"plugin"` means that it was resolved from an installed plugin.